`networking.type` is the environment setting that selects the network mode of a Claude Managed Agents (beta) cloud environment, and its recommended value is `limited`. Pair it with an `allowed_hosts` list (`allowedHosts` in Java and PHP, `AllowedHosts` in C# and Go) holding only the hosts the agent needs. Do not leave the mode to a default: a create request with no `networking` object (`Networking` in C# and Go) might get `unrestricted`. Send the object each time you create an environment.